**`fail_mode` in the Inference hooks configuration**

`fail_mode` is a field of the `inference_hooks_configuration` setting returned by the Compliance API's Get effective organization settings endpoint (GET `/v1/compliance/organizations/{organization_id}/settings`). Inference hooks ask an organization's endpoint for verdicts on prompts, and `fail_mode` decides the outcome for a request that gets no verdict. With `fail_open` the request is allowed, and with `fail_closed` it is blocked. The `shadow_mode` field overrides this: while it is true, verdicts are only recorded and no request is blocked, regardless of `fail_mode`.

An excerpt of the setting's `value`:

```json
{
  "fail_mode": "fail_closed",
  "shadow_mode": false
}
```